Two organizations are involved in attributing requests to end customers on an Anthropic-hosted deployment of Claude in Microsoft Foundry. One holds the Foundry resource, and the other, on the Claude API, creates the user profiles. They have to be linked, or a request with one of those profile IDs gets a `400`. The profiles live on the Claude API side because Foundry lacks the `/v1/user_profiles` endpoints.